**Q: I've always thought of Claude as a writing tool. Is it worth trying on code, or is that an afterthought?**

Coding is far from an afterthought: it is one of Claude's greatest strengths. Anthropic's AI assistant performs strongly on real-world coding tasks, and it can help in three ways. Claude can write code, debug code, and explain code. You could describe a function you need, share a snippet that fails and ask what is wrong, or ask for a walkthrough of something a colleague wrote. That help extends across multiple programming languages, so it isn't tied to a single one.